An application built on the Claude Agent SDK may need to keep a subtask's material out of the main conversation, run several analyses at once, or apply expert instructions without lengthening the main agent's prompt. One feature covers all three needs. The main agent spawns a separate agent instance and hands it a focused piece of the work, and that instance is called a subagent.